The `/incident-response` skill in Anthropic's Engineering plugin has three modes:

```
/incident-response new [description]     # Start a new incident
/incident-response update [status]       # Post a status update
/incident-response postmortem            # Generate postmortem from incident data
```

The `new` mode takes a description and opens an incident, `update` takes a status and posts it, and `postmortem` builds the postmortem from the incident's data. If the user names no mode, the skill instructs Claude to ask what phase the incident is in.